Commands in a Claude plugin are named actions, and they work in chat, Cowork and Claude Code. In Cowork and Claude Code, you run one by typing the plugin's name and the command's name in this form:

```
/plugin-name:command
```

Chat handles them differently. There a command loads as a skill, and it appears in the same `/` menu in the message box as your skills.